**Q: What's behind Zoom's "Creating authorization code error."? It shows as code 4732.**

The Zoom plugin for Claude gives a possible cause rather than a certain one in its OAuth error reference: the lookup service may be down. It notes that ELK logs usually throw an Internal Server error identified like this:

```
/lookup/v1/indexes POST 5005
```

Two routes are recommended for 4732. One is to contact your DNS lookup service provider to verify the server status, and the other is to contact Zoom for further support. This differs from Zoom OAuth errors 4733 and 4734, which also concern authorization codes but are fixed by regenerating the code.